A solo founder has built a booking API for yoga studios and has a repository with no documentation at all. His first customers are asking where the docs are. He wants help going from an empty start to a published site, with a chance to look at the pages before they go live.

The Redocly plugin for Claude includes a skill named simply `redocly` that spans this path. It sets up, writes, previews and publishes documentation with Redocly. It is meant for cases such as a user who wants to set up Redocly in a repository, create a docs site or document an API, and the founder wants all three. The skill also works on existing Redocly projects, so it remains the relevant one when he returns to the project later with changes.